During an internal red-team exercise, Elias pastes a forbidden instruction into a screenshot instead of typing it, then attaches the image in Claude Code. His manager asks which Claude apps gateway setting closes that route.

None does. The `input_tagging` key in a Bedrock upstream's `guardrail` block (Claude Code v2.1.316 or later on the gateway server) chooses where the gateway adds Amazon Bedrock guardrail input tags, but no value stops a developer who deliberately puts text where no tag goes. The guardrail can't be counted on to evaluate content the gateway leaves untagged, which includes, among others:

- messages that the chosen value leaves out
- tool definitions and tool call inputs
- images and PDFs
- the system prompt, unless the value is `all_messages_and_system`

Tool results are another gap. If the AWS account or organization enforces a guardrail, Amazon Bedrock's documentation explains how that guardrail treats input tags.